A warehouse-robotics firm upgraded its route-planning code agent to Claude Opus 5.6 and expected to replace the Claude Opus 5 model that reviews the agent's approach mid-task, since its version number is now lower.

No change is required. In the advisor tool (beta, type `advisor_20260301`), where an executor model consults an advisor model, `claude-opus-5` is a valid advisor for a Claude Opus 5.6 executor.

Five advisors share the same reach: Claude Opus 5.6 (`claude-opus-5-6`), Opus 5.5 (`claude-opus-5-5`), Opus 5 (`claude-opus-5`), Mythos 5 (`claude-mythos-5`) and Fable 5 (`claude-fable-5`). Every executor in the compatibility lists accepts them apart from four: Claude Fable 5.1, Mythos 5.1, Fable 5.2 and Mythos 5.2. Should the firm later move the agent to one of those four, keeping `claude-opus-5` would produce a `400 invalid_request_error` naming the pair.